Over two years, Owen has edited his dog collar listing on Etsy many times. He suspects something in it is now wrong, perhaps a price that doesn't fit its neighbours or a colour name that only he understands, but he can't spot it by scrolling.

The check-options skill in the Variations & Personalization for Etsy plugin for Claude is built for this kind of review. It examines a listing's variations (choices such as size and colour) and its personalization (the text, dropdown or photo upload fields that buyers fill in) and looks for mistakes. Examples of those mistakes are sold-out options, odd prices, confusing names and unclear instructions.

The skill is used when a seller asks to review options, so Owen's request is simply to have the options on the collar listing reviewed, including the instructions for the pet's name field.